"Weight the two voices differently" is a rule near the end of the client-side compaction prompt for Claude Fable 5.1, the instruction for summarizing a long conversation in application code. Whatever the user said, asked for, shared, or established is kept carefully and close to the user's wording. The model's own explanations and reasoning may shrink to what they concluded or produced. A limit applies: condensing must not drop anything from the prompt's six required items (problems, options, decisions, current state, open work, exact details), which stay complete even if the summary grows.